**Q: Blocking on a task in anthropic-sdk-csharp: ever allowed?**

Only in two places, if the task is unfinished. The repository's own rules in REVIEW.md of anthropics/anthropic-sdk-csharp tell reviewers to report as Important any use of `.Result`, `.Wait()` or `.GetAwaiter().GetResult()` on an unfinished task. The exception is code inside a synchronous `Stream` override or a synchronous `Dispose` override, where these calls are not covered by the rule. The condition about the task being unfinished is part of the rule's wording, and all three forms of the call are treated the same way.